# Restrict organization creation and Tenant Restrictions

Restrict organization creation and Tenant Restrictions are the two controls for personal accounts on a company's domain and network when it winds down Claude Enterprise after moving to Claude Desktop on 3P, the desktop app on a third-party inference provider. If the Enterprise Admin Console manages the new deployment, the ID of the new organization has to be included in the allowed list.